**Exercise with solution: will the third answer fit?**

A log-analysis assistant uses thinking and tools on Claude Haiku 4.5 through the Claude API. The model has a 200k-token context window and strips previous thinking blocks, and interleaved thinking (reasoning between tool calls) is not in use. The token counts are invented for practice.

| Block | Tokens |
|---|---|
| Tools | 45,000 |
| First user message | 60,000 |
| Thinking | 3,000 |
| First text response | 500 |
| Tool use | 300 |
| Tool result | 70,000 |
| Second text response | 2,200 |
| New user message | 18,000 |

**(a) What does turn 2 occupy?** Its input is the first six rows, thinking included: 178,800 tokens. Inside a tool use cycle all input and output counts, so the 2,200-token reply raises the total to 181,000.

**(b) What is billed as output across turns 1 and 2?** Everything Claude generated: 3,800 tokens (thinking, text, tool use) and then 2,200.

**(c) What is turn 3's input?** Tools, first user message, first text, tool use, tool result, second text and the new user message. The old thinking is the only item that drops out: 181,000 − 3,000 + 18,000 = 196,000.

**(d) What can go wrong?** Just 4,000 tokens remain. If Claude's reasoning in turn 3 runs past that, the window limit ends the output inside the thinking block and the user receives no text response.

**(e) Where can space be recovered?** Losing the old thinking freed only 3,000 tokens, whereas tool definitions hold 45,000. The tool search tool defers those definitions, which makes it one option for shrinking that row.